A shared retry wrapper at a solar-panel installer resends any call that times out or gets a server error. The developer adding Slack automation asks whether some call should bypass it.

In the Claude Tag API, a beta for Claude Enterprise organizations only, exactly one should: creating a Bundle, the Claude Tag resource that holds instructions, credentials, and domain entries. Repeating that request creates a second Bundle, and no endpoint takes an `Idempotency-Key` that could prevent it. Every other change is safe to repeat.

For the create call, a timeout or a `5xx` error calls for a different sequence:

1. Wait briefly.
2. List your Bundles.
3. Resend the create request only if the new Bundle isn't there.

Lists are ordered newest first by `created_at`, which makes a recently created Bundle easy to spot.